A data analyst named Devraj has one afternoon free and only cares about getting structured output back from Claude. Looking at the six-lesson tool use course in Anthropic's anthropics/courses GitHub repository, he spots the third lesson, "Forcing JSON with tool use", and wonders whether he can jump straight to it.

Anthropic's advice is to begin at the start instead. The course's README recommends opening with the first lesson, "Tool use overview", and gives the reason: "each lesson builds on key concepts taught in previous ones." A lesson in third position therefore rests on ideas introduced before it.

For Devraj, following that recommendation means reading "Tool use overview" first, then working through "Your first simple tool", and only after those two reaching the JSON lesson he wanted. All of them are listed in `tool_use/README.md`.